The selling point of a research-assistant startup is shipping new Claude capabilities as soon as they are announced. Its spending has to go through AWS, and the founder wants to know which AWS route keeps the product closest to launch day.

Claude Platform on AWS suits that goal. Anthropic operates it, and features typically arrive there the same day as on the first-party Claude API. Same-day availability is typical rather than guaranteed, and the platform has some feature limitations, so the team should check a specific capability against those before promising it to customers.

Amazon Bedrock works on a different calendar. Both of its endpoints, `bedrock-mantle` and `bedrock-runtime`, follow the Amazon Bedrock release schedule. For this startup, Claude Platform on AWS combines AWS Marketplace billing with timing that generally tracks the Claude API.